Whether community property matters for bar study depends on the exam. A California candidate meets it on state-specific essays, while someone sitting a pure Uniform Bar Exam, with one set of rules and no state content, can treat it as irrelevant. California, Texas, Arizona, Nevada, New Mexico, Washington, Idaho, Louisiana and Wisconsin are the states listed as community property states. Both the list and the testing note come from `bar-prep-questions` in the Law Student plugin of Anthropic's claude-for-legal repository.